`ListMemoryStores` is a narrow AWS IAM action on Claude Platform on AWS: it authorizes `GET /v1/memory_stores` and nothing else. Reads aimed at a single memory store, including the ones that list its contents, map to `GetMemoryStore`:

```text
GET /v1/memory_stores/{id}
GET /v1/memory_stores/{id}/memories
GET /v1/memory_stores/{id}/memories/{id}
GET /v1/memory_stores/{id}/memory_versions
GET /v1/memory_stores/{id}/memory_versions/{id}
```

Both action names take the `aws-external-anthropic:` prefix in a policy.